**Contextual embedding similarity for evaluating Claude summaries**

Contextual embedding similarity is a metric for judging legal summaries produced with the Claude API. It works by creating embeddings, which are vector representations of text, for both the generated summary and the reference summary. The similarity between the two embeddings is then calculated, often with cosine similarity. A higher score indicates that the generated summary captures the semantic meaning and context of the reference, and this holds even if the exact wording differs.